**Issuer URL for Google Cloud tokens in Claude API federation? And how does Anthropic check the signature?**

The issuer is `https://accounts.google.com`. With Workload Identity Federation, Anthropic validates these Google-signed identity tokens directly through standard OpenID Connect (OIDC) discovery. Google publishes its discovery document publicly, so verification needs no additional Google Cloud configuration from you. When you register the federation issuer with Anthropic, choose discovery mode:

```json
{
  "name": "gcp",
  "issuer_url": "https://accounts.google.com",
  "jwks": { "type": "discovery" }
}
```

One registration of this issuer serves Cloud Run, Cloud Functions, App Engine, Compute Engine, and GKE with Workload Identity. Tell workloads apart with federation rules rather than extra issuers.